A user profile on Claude Platform identifies which of your end customers an API request is for. Anthropic launched the feature on October 20, 2026 for operators of platforms or gateways and for resellers of API access. With that information, a safety enforcement action could apply to one end customer instead of the whole organization. The SDK and the `ant` CLI both supported the new `/v1/user_profiles` endpoints.